A researcher follows a colleague's instructions for reviewing what Claude knows about him, but his menus look different. He also notices that Cowork tasks never pick up context from his chats.

His organization may be among the small number of Claude Team and Enterprise organizations that still use the legacy memory from chats experience. The Settings menu shows which one he has: Memory appearing in Settings > Capabilities means the legacy experience, while Settings > Memory means the new one. Legacy memory applies to chats on the web, Claude Desktop and Claude Mobile, and it is not currently available for Cowork. If he finds Memory under Capabilities, the missing context in Cowork is expected, and instructions written for the new memory experience don't describe his account.